An in-house lawyer at a trucking company cannot recite from memory every place its drivers are employed, but HR can export a list of locations.

That export is enough for the employment-legal plugin in Anthropic's claude-for-legal repository. Before its cold-start interview asks any questions about the footprint, meaning every state and country with employees, it asks for an existing document: a jurisdiction table, a state-by-state coverage memo, or a list of active employee locations from the HRIS (the company's HR system). He can paste the contents or share a file path, and Claude is to extract the footprint from it. Saying "no" leads to questions one at a time.

The footprint feeds /wage-hour-qa, /worker-classification, /hiring-review, /termination-review and /policy-drafting. It matters because every wage-hour question, worker-classification check and handbook supplement branches on the company's jurisdictions.